**Q: Can I see token counts and cost per thread for Managed Agents on Bedrock? I'd like to know which subagent is the expensive one.**

Each thread in the documented example response of List Session Threads (beta Managed Agents API on Amazon Bedrock) has a `usage` object:

```json
"usage": {
  "active_seconds": 0,
  "cache_creation": {
    "ephemeral_1h_input_tokens": 0,
    "ephemeral_5m_input_tokens": 0
  },
  "cache_read_input_tokens": 0,
  "input_tokens": 0,
  "list_cost": {
    "amount": "2500",
    "currency": "USD"
  },
  "output_tokens": 0,
  "server_tool_use": {
    "web_fetch_requests": 0,
    "web_search_requests": 3
  }
}
```

Tokens are reported as `input_tokens`, `output_tokens` and `cache_read_input_tokens`, and `cache_creation` splits into `ephemeral_1h_input_tokens` and `ephemeral_5m_input_tokens`. Under `server_tool_use` you get `web_fetch_requests` and `web_search_requests`, and `active_seconds` is included too. For cost, read `list_cost`, which pairs an `amount` with a `currency` such as `"USD"`. The `amount` is a string, so convert it before comparing threads numerically.